# Anatomy of a JSON prompt for Claude, clause by clause

One sentence pair can carry a complete output format. The prompt below asks Claude to turn customer feedback into JSON through prompting alone:

```text
You're a Customer Insights AI. Analyze this feedback and output in JSON format with keys: "sentiment" (positive/negative/neutral), "key_issues" (list), and "action_items" (list of dicts with "team" and "task").
```

The customer's feedback follows it in the same user message.

| Clause | Job |
|---|---|
| `You're a Customer Insights AI.` | Gives Claude a role before anything else |
| `Analyze this feedback` | States the task |
| `output in JSON format with keys:` | Begins the format specification |
| `"sentiment" (positive/negative/neutral)` | Enumerates the permitted values of a categorical field |
| `"key_issues" (list)` | Marks a field that holds several items |
| `"action_items" (list of dicts with "team" and "task")` | Names the keys inside each nested object |

The order runs from role to task to format. Every key has a short parenthetical beside it, so the shape of its value is stated where the key is introduced. One entry of `action_items` in a matching response looks like this:

```json
{
  "team": "UX",
  "task": "Create a feature discovery guide or onboarding flow"
}
```

JSON is one of several options for this technique. XML or a custom template can define the format too, and in each case a precise definition is what gets Claude to follow all the required formatting elements.

There is a limit on when to write a prompt like this. If the JSON must conform to a schema, the structured outputs feature of Claude Platform is the recommended route. The inline description suits developers who need more flexibility than a schema allows.